Marta bakes sourdough for a weekend market and sells bread-making kits through her online shop, which is built on Squarespace. She is also planning a second venture, a line of jams, and it still needs a web address. She would like to deal with both from the assistant she already talks to.

The Squarespace plugin for Claude covers both jobs. It lets a user find a domain name for a new idea, and it lets a user run a Squarespace store's orders, products and customers from within Claude. Marta can look for an address for the jam line and then turn to the shop she already has.

The plugin is listed in the Claude marketplace at claude.com/marketplace/plugins/squarespace, where the listing has an "Add to Claude" link that opens in a new tab.